# Troubleshooting: a Rust request to bedrock-mantle works for one Claude model and not another

**Situation.** A program built on the Rust SDK calls Claude in Amazon Bedrock on the `bedrock-mantle` endpoint, which serves the Messages API. The request succeeds until you change the model.

**Baseline.** Return to this request for Claude Opus 5.5, assuming your AWS account has access to that model. The crate is added with `cargo add anthropic --features bedrock`.

```rust
use anthropic::{
    platforms::bedrock_mantle,
    types::messages::{MessageCreateParams, MessageParam},
};

let client = bedrock_mantle::ClientBuilder::from_env()
    .region("us-east-1")
    .build()?;

let question = MessageParam::user("Hello, Claude");
let params = MessageCreateParams::new("anthropic.claude-opus-5-5", [question], 1024);
let message = client.messages().create(params).await?;
println!("{}", message.text());
```

The first argument to `MessageCreateParams::new` is the model ID, followed by the messages and the maximum token count. Examine that first argument against three checks.

1. **Does the ID have its prefix?** On `bedrock-mantle`, model IDs start with `anthropic.`, as in `anthropic.claude-opus-5-5`.
2. **Is the model on this endpoint at all?** Amazon Bedrock offers Claude Fable 5.2 and Claude Mythos 5.2 only through `bedrock-runtime`, the separate endpoint behind the `InvokeModel` and `Converse` APIs. AWS publishes "Endpoint availability by models", which tells you where each model is served.
3. **Does the model require verification?** Claude Mythos 5.1 (`anthropic.claude-mythos-5-1`) and Claude Mythos 5 (`anthropic.claude-mythos-5`) are active on `bedrock-mantle`, but availability is limited and verification is a condition of access.

The Mythos versions are easy to confuse. Versions 5 and 5.1 raise an access question on `bedrock-mantle`, and version 5.2 raises an endpoint question.